The demand-draft skill, invoked as `/demand-draft`, is part of the litigation-legal plugin in the GitHub repository anthropics/claude-for-legal. It turns a completed demand intake into a demand letter draft, and drafting is gated on a checklist covering privilege, FRE 408 (the federal settlement-communication rule), waiver and admission. Its outputs are a .docx draft, a post-send checklist and an offer to create a matter. The skill is meant for requests such as "draft the demand" or "write the [type] letter", or for a user whose finished demand intake is ready to become a sendable draft.